Anthropic's Code Modernization Playbook says effective agentic coding solutions comprise three essential technical components. The first is memory systems for maintaining context across long-running projects. The second is function capabilities for executing complex transformations. The third is the ability to connect to many tools through open standards like the Model Context Protocol (MCP). The playbook says these components work together to ensure successful modernization outcomes.